**I've got a neat idea for improving the official MCP Registry. If I send it in and they build it, do they owe me anything?**

No. Under the Official MCP Registry Terms of Service, feedback or suggestions you give about the Registry or about the Model Context Protocol itself may be used by the Registry's operators without any obligation to you. That permission also extends to other parties whom the operators allow to use it.

Sharing is entirely your choice, since nobody is required to provide feedback or suggestions in order to use the Registry. Decide before you send the idea whether you are comfortable with it being used on those terms.